A shipyard's developer sees security-check results on recent builds of the welding-procedure plugin, but an older version shows nothing, and she wants to know what controls the check. The feature is content scanning, an organization setting in claude.ai for Claude Enterprise. While it is on, newly stored plugin versions are scanned, although claude.ai exempts some. The Plugins API reports the outcome in each version's `content_scan` field, which she can read with an Enterprise Admin API key that has the `read:plugins` scope:

```
GET /v1/organizations/plugins/{plugin_id}/versions/{version}
```

A version that was not scanned has `content_scan: null`, for example because it was stored before the setting was turned on. Scanning is not offered to organizations that use customer-managed encryption keys or zero data retention. The Plugins API itself is limited to Claude Enterprise organizations without HIPAA readiness enabled.